A high school teacher preparing a lesson on how websites remember visitors opens her browser's storage view on claude.ai and finds a jumble of entries. She wants a simple way to sort them for her students.

Those entries are cookies, and Anthropic sorts the ones used on its websites into three categories: Necessary cookies, Analytics cookies and Marketing cookies. The Anthropic Privacy Center publishes a table for each category, giving every cookie's name, purpose, domain, first- or third-party origin and lifespan. She can match what her browser shows against those tables and group the names under the three headings.

The tables may be updated from time to time, so she should check them again before reusing the lesson. For more on how and why Anthropic uses cookies, she can read Anthropic's Cookie Policy.